A communications director at a manufacturing firm keeps missing publication dates while drafts wait for legal approval. He asks whether an AI pre-check shortens the wait, and whether it means lawyers stop reading.

Anthropic reports a result from its own Marketing Material Self-Review Tool, which lets marketers check drafts with Claude before sending them to Legal. After the tool went live, turnaround time for review dropped from two to three days down to 24 hours.

Anthropic's lawyers still read every blog post. The self-review layer only clears the obvious issues, so that review time can go to the calls that require judgment. The 24-hour figure is Anthropic's account of its own legal team, and it describes a process in which a lawyer's final review remains in place.